An Azure-hosted Claude deployment can be set up so that inference stays inside the United States, at 1.1 times the standard price. On the first-party Claude API, this behavior and this surcharge come from sending `inference_geo: "us"`. Claude in Microsoft Foundry ties them to the type of the deployment: the equivalent choice there is the deployment type called US Data Zone Standard.